When a user revokes a SaaS app's access to Zoom, the app's response is to delete the Zoom tokens it has stored for that person. It learns of the revocation through a webhook endpoint, and the ID of the affected user comes from the payload:

```javascript
const userId = req.body.payload.user_id;
await deleteUserZoomTokens(userId);
```

"Building a SaaS App with Zoom OAuth Integration", a guide in the partner-built Zoom plugin in Anthropic's knowledge-work-plugins repository, shows this pattern and refers readers to the `webhooks` skill for setup. The code runs when `req.body.event` equals `app_deauthorized`.